**`{bundle_id}`, `{target_id}`, `{credential_id}` and `{domain_id}`**

`{bundle_id}` and three other placeholders appear in paths of the Claude Tag API, a beta for Claude Enterprise organizations. Each takes the `id` of one kind of resource, recognizable by its prefix:

| Placeholder | Resource | Prefix |
| --- | --- | --- |
| `{bundle_id}` | Bundle | `capp_` |
| `{target_id}` | Bundle target | `btgt_` |
| `{credential_id}` | Bundle credential | `apc_` |
| `{domain_id}` | Domain entry | `apr_` |

An `id` that isn't a valid identifier of the expected kind returns `400`.